**What's the minimum my self-hosted server needs before uploads work?**

*New here. Claude Managed Agents is running on our own hardware, and I'd like clients to send files.*

It needs a file store, meaning a place where the server keeps each file's contents. Until you provide one, the Files API on a self-hosted Claude Managed Agents server stays off. Two kinds of store exist. A bucket works, and Amazon S3, Google Cloud Storage and Azure Blob Storage are the supported backends. A directory also works, but only for servers that run on one host. Keep in mind that the Files API is in preview on self-hosted servers.